**Q: In Anthropic's prompt engineering tutorial, is there somewhere to tinker with the prompts myself, and can I check my work?**

Both are provided. Every lesson in Anthropic's Prompt Engineering Interactive Tutorial has an area at the bottom called the "Example Playground." There, learners are free to experiment with that lesson's examples and see for themselves how changing a prompt can change Claude's responses. For checking work, the README links an answer key, which is a Google spreadsheet. The tutorial lives in the GitHub repository anthropics/prompt-eng-interactive-tutorial and was written to use Claude 3 Haiku. It now carries a notice that it is unmaintained and was written for models that have been retired.